**What do the `create` calls give back?**

*First week with Claude Managed Agents in Rust. After creating an agent and an environment, which piece of the result am I supposed to hold on to?*

Keep the `id` field. Both `client.beta().environments().create(params)` and `client.beta().agents().create(params)` are async, so you `.await` them, propagate errors with `?`, and read `id` from the value that comes back:

```rust
let environment_id = client.beta().environments().create(env_params).await?.id;
let agent_id = client.beta().agents().create(agent_params).await?.id;
```

`env_params` is an `EnvironmentCreateParams` and `agent_params` is an `AgentCreateParams`. The first result's `id` is the environment ID, and the second's is the agent ID. Store both, because starting a session with this beta API takes the two IDs, and agents persist for reuse.